**Q: Coming from scripting languages, Go structs trip me up. How do I lay out the model, token limit and user text for one Claude request?**

All three go into `anthropic.MessageNewParams`, which you pass to `client.Messages.New` in the Claude API Go SDK:

```go
response, err := client.Messages.New(context.Background(), anthropic.MessageNewParams{
    Model:     "claude-opus-5-6",
    MaxTokens: 16000,
    Messages: []anthropic.MessageParam{
        anthropic.NewUserMessage(anthropic.NewTextBlock("What is the capital of France?")),
    },
})
if err != nil {
    log.Fatal(err)
}
```

Read it from the inside out. `anthropic.NewTextBlock` wraps your text, `anthropic.NewUserMessage` turns that block into a user message, and the message sits in a slice of `anthropic.MessageParam`. A context is the first argument, here `context.Background()`. The call returns two values, so check `err` before you use `response`. This example targets Claude Opus 5.6.